Two files land in `demand-letters/[slug]/` after a user approves a demand letter in the claude-for-legal litigation-legal plugin: `draft-v[N].docx`, written using the docx skill, and a post-send `checklist.md`. Approval comes out of in-chat drafting and revision. The starting template is a seed doc when the plugin's `CLAUDE.md` supplies one, and a soft template for that demand type when it does not. This sequence follows the pre-draft gate in the demand-draft skill.